A developer building a deadline calculator for a landscaping firm wants to know what actually passes between his server and Claude when a manager types, "What day is 103 days from today?"

With the Claude API, this question becomes a multi-turn tool exchange, meaning Claude requests more than one tool before answering. It unfolds in this order:

1. The user's question goes to Claude.
2. Claude replies with a tool use block, a structured request to run a tool, naming `get_current_datetime`.
3. The server runs that function and sends back the result.
4. Claude sees that it needs more and requests `add_duration_to_datetime`.
5. The server runs that function and returns its result.
6. Claude now has what it needs and gives the final answer.

The addition depends on today's date, so the two requests come in sequence.